Direct application is a route into Enterprise Frontier Safeguards (EFS) for customer traffic (beta) in which each customer applies to Anthropic. It covers a company only if Anthropic has told that company its customers apply directly. Such a company doesn't check its customers' eligibility, and it doesn't mark their user profiles, the API records that distinguish one customer's requests from another's. On this route, every customer holds their own key and their own bucket for safety data.